**A Python helper that asks, lets tools run and prints the reply**

To wrap a tool-using request to `claude-opus-5-6` in a single Python function, you need the loop to finish and hand over only its last message. You then filter that message's `content` for blocks of type `"text"`. The method that does the first part is `until_done()` on the beta tool runner. The two tools below are assumed to be `@beta_tool` functions.

```python
client = anthropic.Anthropic()

def ask(question):
    runner = client.beta.messages.tool_runner(
        model="claude-opus-5-6",
        max_tokens=1024,
        tools=[get_weather, calculate_sum],
        messages=[{"role": "user", "content": question}],
    )
    final_message = runner.until_done()
    for block in final_message.content:
        if block.type == "text":
            print(block.text)
```